Worried that loose ends would confuse the API, a freight-quoting startup added a pre-send filter. It deletes any rate-lookup call that never got an answer, along with any paragraph that was later rewritten. The filter fires mostly after `claude-fable-5` refuses and another model finishes the quote.

For requests that use Resumable Messages, a beta feature with the `resumption-2026-10-08` header, this filter should be turned off after a fallback. The history goes back with every complete block as it was received. The Claude API deals with the unanswered calls itself: it skips each tool call that has no result and comes before a `fallback` block, the marker of the model switch, in the same `assistant` message.

Two jobs remain for the startup's code. It must not execute a skipped call, and it should hide superseded text from the customer's screen while leaving that text in `messages`.